**`max_buffer_size` default (Claude Agent SDK, Python)**

`max_buffer_size` is an option of `ClaudeAgentOptions` in the Claude Agent SDK for Python, and it sets the maximum buffer size for the JSON messages that the SDK reads. Its default is 1MB, which is 1,048,576 bytes. Work with images or large data can go past that limit and cause a buffer overflow error. The option takes a number of bytes, so a larger limit is written like this:

```python
from claude_agent_sdk import ClaudeAgentOptions

options = ClaudeAgentOptions(max_buffer_size=10 * 1024 * 1024)  # 10MB
```